**Incident Review: Shift-Change Notices Rejected in Claude Managed Agents**

*What happened.* A warehouse team runs long sessions on Claude Managed Agents. At each shift change, its backend tells the agent which loading docks are open. The agent definition's `system` field, which sets the top-level system prompt, is fixed for the lifetime of a session, so the team delivers these updates as `system.message` events, which add system-level context to a session already under way. After the team deployed a new agent configuration, every update came back with the validation error `model_does_not_support_mid_conversation_system`.

*First theory, discarded.* The deployment had changed the models of two subagents, and the on-call engineer suspected them. Subagent models play no part in this check. A `system.message` is delivered to the primary thread alone, so the primary model is the only one the platform examines.

*Cause.* The same deployment had set the primary model to Claude Sonnet 5, which does not accept `system.message`. The error code reports exactly this condition: the agent's primary model lacks support for the event.

*Fix.* The team moved the primary model to Claude Sonnet 5.5 and left the subagents as they were. Any of these primary models would have been accepted:

- Claude Fable 5, Claude Fable 5.1, Claude Fable 5.2
- Claude Mythos 5, Claude Mythos 5.1, Claude Mythos 5.2
- Claude Opus 4.8 and later
- Claude Sonnet 5.5 and later
- Claude Haiku 5.5

*Follow-up.* Configuration reviews now compare the primary model with this list for every agent that receives `system.message` events.